**What happens in openshell-policy if someone enables web tools or an MCP server for just one session?**

The `admit` step refuses it. In the openshell-policy design from anthropics/claude-quickstarts, `admit` reads the resolved agent for the Claude Managed Agents session, so a session creator who turns web tools or MCP servers on for a single session is caught there. Timing is the caveat. A change made after the work item was already admitted is not held by this check until the next work item comes along, and the threat model lists that interval as uncovered.